# Worked example: reviewing contracts with a Managed Agents workflow

Suppose you ask an agent in Claude Managed Agents to review a few hundred contracts and reconcile what they say. That is too much for one conversation. With the dynamic workflows beta turned on, the agent that the session runs can write a workflow for the job: a program that runs other agents, gathers their results, and combines them. One possible run goes as follows.

**Phase one, "Read the contracts."** A phase is a named stage of a run, and a workflow can divide its work into several. Here the program runs many reader agents at the same time, which is called fanning out. Each reader returns its result to the program. The session's agent doesn't receive these results, and it doesn't pick the next step.

**Phase two, "Reconcile the findings."** The program determines which agent runs next and writes its prompt, passing along what the readers returned. Within a phase, the program can repeat work and choose what to do from an agent's result. In this run, it has the reconciled draft revised until a review passes or a set number of rounds is used up.

**Your view of progress.** The run's phase events tell you how far the work has come.

**After the run.** Once the run ends, the session's agent gets a turn to read what the run did. It might give you the reconciled findings, or it might start another run. In some cases this turn comes later or doesn't come.

Another request would produce another structure, since each workflow that the agent writes has its own phases and agents.